Kwame supports a retail chain's staff accounts. He can log most colleagues out of Claude, but his request for one HR coordinator is turned down. The coordinator is a membership admin in the organization, and that is the cause.

Kwame called Sign Out User in the Claude platform's beta organization Users API:

```
POST /v1/organizations/users/{user_id}/sign_out
```

It answered with HTTP status 403 and the error code `cannot_sign_out_membership_admin`. The code means that the member is a membership admin and that the person the API key or token belongs to is not allowed to sign out membership admins. The limit sits with the person behind the credential, in this case Kwame. The error's `details` object, of type `BetaCannotSignOutMembershipAdminErrorDetails`, holds the same `error_code` string.